**Ordering a message list correctly**

A valid history reads like people taking turns: user "What's 1 + 1?", assistant "1 + 1 is 2.", user "And 3 more?", assistant "3 + 2 is 5". Leaving out the assistant's first reply would place two user messages back to back, which is not allowed, and consecutive assistant messages are ruled out in the same way. This turn-taking is called message role alternation, and it is a requirement of the Amazon Bedrock API when sending conversations to Claude.